For looking up cryptocurrency data with Claude, one marketplace plugin has tools whose names point to the data involved. Search appears in `search_cryptos` and `search_crypto_info`, and quotes appear in `get_crypto_quotes_latest`. Information and metrics are named in `get_crypto_info` and `get_crypto_metrics`, while `get_global_metrics_latest` and `get_global_crypto_derivatives_metrics` carry the word "global." All seven belong to the tool list of the CoinMarketCap plugin in the Claude marketplace.